**How to set up the SonarQube plugin for Claude**

These steps cover SonarSource's SonarQube plugin from prerequisites to first use.

**1. Confirm that a SonarQube instance is available.** The plugin requires one, and it can be SonarQube Server, SonarQube Cloud or SonarQube Community Build. Agentic Analysis, the feature that verifies code automatically after each edit, has a narrower requirement: SonarQube Cloud, with those features enabled in the organization's admin settings.

**2. Install the plugin.** It includes six components: the SonarQube CLI (its command-line tool), an MCP Server (a Model Context Protocol server), skills, hooks, slash commands and secrets scanning.

**3. Run the setup command.** After installation, enter:

```
/sonarqube:integrate
```

This command walks through CLI installation, authentication, and wiring up the MCP Server and hooks.

**4. Check a quality gate.** A quality gate is the set of conditions that code has to satisfy. Once setup is complete, slash commands are ready to use, such as this one:

```
/sonarqube:quality-gate
```

**5. Ask in plain language.** Slash commands are not the only way in. Natural prompts also work, and SonarSource's listing gives three examples:

- "analyze my code for issues"
- "show open SonarQube findings"
- "check my coverage"